# Planning memo: fitting an advisor inside a session budget

**Scope.** A backend agent on Claude Managed Agents (beta) runs `claude-sonnet-5` and consults `claude-opus-5-6` as its advisor, a model that the primary thread asks for guidance mid-turn. Amazon Bedrock doesn't offer advisor models. The Python SDK definition:

```python
agent = client.beta.agents.create(
    name="Backend engineer",
    model="claude-sonnet-5",
    system="You implement backend features end to end. Consult the advisor before major backend design decisions.",
    multiagent={
        "type": "multiagent_20261001",
        "advisor": {"type": "enabled", "model": "claude-opus-5-6"},
    },
)
```

**What drives spend**

1. *Rate.* Consultations are charged at the advisor's rates, here those of `claude-opus-5-6` and not `claude-sonnet-5`.
2. *Timing.* The advisor receives the primary thread's whole conversation so far each time, so late consultations carry more input tokens than early ones.
3. *Caching.* The advisor side caches prompts automatically, and the `advisor` setting has no field for tuning it. Cache-read prices differ by model.

**Budget effect.** Advisor tokens count against the session budget at the advisor model's list price. A budget's amount is in cents, so "500" means $5.

**Measurement.** Consultation tokens show up in the advisor thread's usage and are part of the session's usage totals. Comparing the two shows the advisor's share.

**Exit plan.** If that share is too high, update the agent:

```json
{
  "multiagent": {
    "type": "multiagent_20261001",
    "advisor": { "type": "disabled" }
  }
}
```

The agent already has the `multiagent_20261001` type, so `subagents` and `workflows` keep their stored values without being resent. An update that merely omits `advisor` leaves the advisor in place, along with its cost.